**I'm adding a Security posture panel to an internal dashboard for our Claude Enterprise org. What data is on offer?**

The Compliance API gained Security posture data on November 5, 2026, in beta for Claude Enterprise organizations. It came in two forms, and a dashboard can use both.

For the present state, this endpoint returned an organization's current Security posture results:

```
GET /v1/compliance/organizations/{organization_id}/security_posture
```

For changes over time, the Compliance API's Activity Feed recorded changes to attestations on the **Security posture** page, which is found in claude.ai **Organization settings**. The endpoint suits a "current results" view, and the Activity Feed suits a list of attestation changes.